**Two Amazon Bedrock entries exist for Claude Fable 5. Which ID goes with which?**

Match the ID to the Bedrock platform you call:

```
Amazon Bedrock:                    anthropic.claude-fable-5
Amazon Bedrock (bedrock-runtime):  global.anthropic.claude-fable-5
```

Both IDs carry the `anthropic.` prefix, and the bedrock-runtime one adds `global.` in front of it. Bedrock is the exception among the platforms that offer Claude Fable 5, since the Claude API, Microsoft Foundry and both Google Cloud offerings use the bare `claude-fable-5`. Watch out for one AWS mix-up: Claude Platform on AWS is listed separately from Amazon Bedrock, and it takes the unprefixed `claude-fable-5` too.